Without caching, Anthropic's 79-task agent run on Claude Haiku 5.5 would have cost 1.7 times as much if every session is priced in isolation. Using the recorded token counts gives 1.9 times, a higher number because five parallel attempts at each task read cache entries that the other attempts had written. Both factors come from re-pricing identical requests, not from an uncached run. The reason is that the sessions ran on Claude Managed Agents, which handles prompt caching on its own.